Linking Claude API spans to your own OpenTelemetry traces has two forms, and the client in use picks between them. With the Anthropic SDK, you make the call from within one of your own spans, which gives a nesting of your span, the SDK span and the API span. With raw HTTP or another client, you inject the active span's trace context into the request headers. The injection adds a header called `traceparent`, and in Python `TraceContextTextMapPropagator().inject(headers)` performs it.